A product manager wants realistic test cases for an agent, but the records she needs sit in backend systems that her team doesn't run. According to Anthropic's article "Don't let infrastructure slow down your agent build", this often means working with engineering teams to set up staging or UAT environments. Those environments automatically create time-stamped replicas of the backend data needed to create evals, the tests that score an agent's work. The contents of the data can also affect where the work happens. On one engagement by Anthropic's forward deployed engineers (FDEs), the eval data held customer personally identifiable information (PII), so Anthropic agreed to work with it only inside the customer's network.